**Q: I shared a Claude project with our design group last month. We just hired two designers. Do I need to re-share it?**

No. Access tracks the group's membership, so anyone who joins the group later gets the project automatically. The reverse is true too: a member who leaves the group loses access unless they have it another way. Deleting the group removes its access to every project shared with it.

Allow for short delays. Access changes can take up to five minutes to apply, and a group that was just made visible can take a few minutes to show up in the picker. Group sharing is in beta, requires an Enterprise plan, and applies to classic projects. Your new hires must also be members of the organization that owns the project.